**Do I have to send a real message to Claude to see how big my prompt ends up after clearing, or can I check ahead of time?**

You can preview it. The Claude API token counting endpoint supports context management, so it can report the prompt size after context editing, the beta feature that clears older content server-side. In the Python SDK, call `client.beta.messages.count_tokens` with the beta name and your edits:

```python
import anthropic

client = anthropic.Anthropic()

response = client.beta.messages.count_tokens(
    model="claude-opus-5-6",
    messages=[{"role": "user", "content": "Continue our conversation..."}],
    betas=["context-management-2025-06-27"],
    context_management={
        "edits": [
            {
                "type": "clear_tool_uses_20250919",
                "trigger": {"type": "input_tokens", "value": 30000},
                "keep": {"type": "tool_uses", "value": 5},
            }
        ]
    },
)

print(response.input_tokens)
```

Substitute your real conversation for the sample message. The printed number is the count once the tool result clearing settings have been applied.